Several car-wash owners share a regional manager, and a promotions-writing app stores only the first owner's credential. To serve a second owner, the developer reuses that credential and swaps in the second owner's identifier. The result is a 400 that carries no error code.

In linked billing, a Claude Platform OAuth beta, a connection ties a customer's Claude organization to one of your user profiles. A Claude API request made with a customer's access token may name only that customer's profile. Naming another user profile returns `400 invalid_request_error` with no error code.

Keep token and profile matched: with the first owner's token, name only the first owner's profile. The `anthropic-user-profile-id` header can also be left off, since a request with a customer's access token doesn't need it. The beta might not be suitable for production use.